Missing counts and zero findings are different outcomes for a script that reads Claude's Code Review results on GitHub. If the `Claude Code Review` check run's Details text doesn't open with the `code-review-severity` comment, there is no verdict to act on, and the script shouldn't record the pull request as having zero findings. The following command signals the situation with a non-zero exit status and an error containing `no severity line`:

```bash
gh api repos/OWNER/REPO/check-runs/CHECK_RUN_ID --jq '
  (.output.text | split("\n") | first
 | scan("^<!-- code-review-severity: (.*) -->$")[0] | fromjson)?
  // error("no severity line")'
```